**Reconciliation of project and project tag reports**

Reconciliation compares the summed rows of a Usage and Cost Analytics API report by project or project tag (beta) with a total, obtained by repeating the request without its group-by values. Differences in the last few decimal places are rounding. For anything bigger, work in this order:

1. Confirm that rows with no project or no tag value were added.
2. Compare `data_refreshed_at` on both responses; resend both if they differ.
3. Confirm that every page was read.
4. Send both requests again, since results can change between pages.